Marisol runs marketing for a regional bakery chain. She mocked up a promotional flyer with Claude, but her team finishes all print work in Canva, and she has been rebuilding layouts there by hand from screenshots.

In Claude Desktop on third-party (3P), version 20.10192.0 or later, she can skip the rebuilding. A design, meaning an editable artifact such as a wireframe or flyer that Claude makes, can be sent to another app such as Canva, Gamma, or Miro. Marisol opens the design, clicks **Export**, and looks under **Send to**.

The **Send to** list shows only supported apps whose connector is set up for her and that she hasn't turned off. If Canva is missing, she should check those two conditions. The option applies to designs only, so slide decks can't be sent this way.